"Act as the user" describes the model of a personal AI assistant, where a person connects platforms such as Google Drive, GitHub and a calendar and the model uses that person's permissions. Anthropic gives two reasons why it does not work for Claude Tag, which places Claude in shared team channels. The first is increasing agent autonomy: agents schedule their own tasks for later and respond to events long after the requester has logged off. The second is multiplayer teams: with several people steering, no single person's permissions would be right all of the time.